**Why `ant` calls the hosted service instead of your own server**

When `ant` CLI commands go to the hosted service rather than to a self-hosted Claude Managed Agents server, the variables that redirect them are missing. This can happen in a shell that forgets variables between commands, as an agent's shell may. The fix there is to supply the server's address and server API key on every invocation, through `ANTHROPIC_BASE_URL` and `ANTHROPIC_API_KEY`. For the Compose stack, run this beside `.env`:

```bash
ANTHROPIC_BASE_URL=http://127.0.0.1:8400 \
ANTHROPIC_API_KEY=$(grep '^CMA_SERVER__API_KEY=' .env | cut -d= -f2) \
ant beta:agents list
```